Producing content and judging it are different cognitive tasks, according to Anthropic. If they are split between two agents, one can focus on writing and the other can focus on applying quality criteria consistently. That reasoning is the basis of the evaluator-optimizer workflow, a generate-evaluate-refine cycle covered in Anthropic's March 5, 2026 article "Common workflow patterns for AI agents—and when to use them," which names it the pattern's key insight.